**Q: I'm our Microsoft 365 admin. How do I roll out Claude in PowerPoint to the sales group?**

Deploy Claude for PowerPoint from the Microsoft 365 Admin Center (admin.microsoft.com):

1. Under Settings, Org Settings, User owned apps and services, turn on "Let users access the Office Store".
2. Go to Settings, Integrated apps, Add-ins.
3. Search Microsoft AppSource for "Claude for Microsoft 365".
4. Assign it to the organization or to specific users or groups, here your sales group.

Two cautions apply. Deployment fails if your admin role is activated through Microsoft Entra Privileged Identity Management (PIM), so use an account with the role permanently active. If Office Store access is disabled, the add-in may not appear for users; deploy with the manifest XML file instead.